Why a streamed Claude response ended and how many tokens it used are facts about the whole message, not about one content block. The Messages API stream delivers both the `stop_reason` and the usage figures in its event for message-level updates, named `message_delta`. A TypeScript SDK loop reads them this way:

```typescript
// stream comes from client.messages.stream({...})
for await (const event of stream) {
  if (event.type === "message_delta") {
    console.log(event.delta.stop_reason, event.usage.output_tokens);
  }
}
```